A 23-point gain is what an advisor model added to Claude Sonnet 5 when it worked as a low-effort executor (the model carrying out the task), compared with that same executor unaided. The consultations went through a loop on the client side rather than through the advisor tool on Claude Platform. Anthropic measured this on long-horizon coding work: the 113 tasks of the DeepSWE benchmark.